Three other companies are developing drugs against the same biological target as hers, and a portfolio strategist has to tell her board who is likely to get there first. The asset-comps skill from the anthropics/life-sciences GitHub repository sets aside extra questions for these rivals in its Research phase, under the heading "Level 1 same-target". Level 1 is the threat level that gets exhaustive coverage.

Beyond the efficacy, safety and dosing data gathered for all Level 1–2 drugs, Claude is told to cover three more points. It describes how the competitor's mechanism differs from the subject asset, which is the drug the comparison is built around. It makes a competitive threat assessment. It also addresses timeline risk, which the skill glosses as "who's ahead", the point the strategist's board is asking about.